Prompt caching is the technique that Anthropic's Hume AI case study credits for the technical gains Hume saw while using Claude. The case study reports that it helped Hume, a voice AI company, reduce costs by 80% and decrease latency by 10% or more. Those percentages describe Hume's own results with Claude as Anthropic published them.